Keeping Grep and file autocomplete out of Jujutsu and Sapling metadata was the goal of one addition in Claude Code 2.1.86. Claude Code keeps exclusion lists of version control system (VCS) directories that those two features do not descend into, and the release extended the lists with two entries, `.jj` for Jujutsu and `.sl` for Sapling.